**I figured any test PR would trigger Code Review once the repo was added. Mine is a draft and nothing happened. What am I missing?**

That depends on how the repository is configured for Claude Code's Code Review. In a repository with automatic reviews, mark your draft pull request ready for review. In a repository set to **Manual (@claude review)**, start the first review by posting a top-level comment, which requires write, maintain, or admin permission:

```
@claude review
```

If the **Claude Code Review** check run still doesn't appear, an Owner or Claude Ship admin should confirm in **Organization settings > Claude Ship** that the **Review** switch is on and the repository is listed under **Repositories**, and that the Claude GitHub App can access it.